**Q: I heard Jun Tsuji's Code with Claude talk is about how coding skill isn't the main bottleneck for making software anymore. Is that the argument?**

Yes, that matches how the session is described. Jun Tsuji's Code with Claude session on the democratization of software development starts from the claim that the barrier to building software has fallen. According to the session description, the real constraint has moved from "can you code?" to "can you put the problem into words?" On that view, what limits someone who wants to build software is whether they can state the problem clearly, and no longer whether they can write the code themselves. This is the session description's claim, which it ties to the global Built with Opus hackathon and to how companies are adopting AI.